**The Local Test page in Zoom Marketplace**

Local Test is the Zoom Marketplace page from which the chatbot setup example of the partner-built Zoom plugin (Anthropic's knowledge-work-plugins repository) installs a Team Chat bot for testing. On that page the developer clicks Add App Now and then Allow. With the app added, the developer opens Zoom Team Chat and, in any channel, types the bot's slash command followed by `help`. For the sample bot that input is `/mybot help`, and the expected reply is the bot's help message.